Mei, an IT administrator, keeps her admin-only commands in a separate folder from the everyday ones, and her hook settings sit in a config folder. She needs Claude Code to find all of them when it loads her plugin.

The complete sample `plugin.json` in the plugin-structure skill's manifest reference (plugin-dev plugin, anthropics/claude-plugins-official) has this kind of layout. Its component path fields tell Claude Code where each part of the plugin is:

```json
{
  "commands": [
    "./commands",
    "./admin-commands"
  ],
  "agents": "./specialized-agents",
  "hooks": "./config/hooks.json",
  "mcpServers": "./.mcp.json"
}
```

`commands` is an array because it lists two directories, and `agents` is a single string naming one. `hooks` and `mcpServers` each point to a JSON file. All of the values begin with `./`, which marks a path as relative to the plugin root, as the reference requires.